**Add to another bundle (Claude Tag Gateways table)**

**Add to bundle**, which reads **Add to another bundle** on a row already in a bundle, is a row action in Claude Tag's **Gateways** table. It opens the dialog directly at the bundle step for a gateway that is already registered. A gateway is a service you run between Claude and your internal systems. Typing the address again in **Connect a gateway** leads to the same step, but it reruns the connection check first unless you skip it. That extra run counts toward the check limit and leaves the stored result as it was.